**I'm about to test an embedded site in my MCP App through a custom connector. My message box shows Chat and Cowork options. Does it matter which I pick?**

Seeing that choice means your account lacks what the test needs. Testing an embedded website with a custom connector (one added by URL) happens in Claude on the web, in a conversation with the unified Claude experience, which combines chat and Cowork. An account whose message box offers **Chat** or **Cowork** doesn't have it.

On Team and Enterprise plans, an Owner or Primary Owner controls it through the **Chat and Cowork unified** setting in **Organization settings > Capabilities**. Embedded sites for custom connectors are also available only to a limited set of organizations, and not in every conversation.